**Code review: a per-customer Safety Case view for an EFS platform**

The change under review adds a page that shows Enterprise Frontier Safeguards (EFS) Safety Cases to a customer whose bucket the platform holds. As described by its author, it polls for Safety Cases with the `user_profile_id` query parameter set to the customer's user profile ID, then displays every message in each result.

**Comment 1: scope.** The view fits only customers whose bucket we hold, since our team reviews those Safety Cases. Customers who hold their own bucket do their own reviews, and we can't respond to those cases.

**Comment 2: the filter isn't complete.** The `user_profile_id` parameter does narrow the poll to one customer, but it can miss a Safety Case. Add a cross-check that lists without the parameter and matches on `transcripts[].user_profile_id`. For anyone porting this, the parameter is `userProfileId` in Java, `userProfileID` in PHP, and `UserProfileID` in C# and Go. The transcript field is `transcripts[].userProfileId` in Java, `transcripts[].userProfileID` in PHP, and `Transcripts[].UserProfileID` in C# and Go.

**Comment 3, blocking: other customers' messages.** A Safety Case naming this customer's user profile can also list messages from other customers. Displaying the whole case could expose them. Before rendering, keep only the messages we sent with this customer's user profile. To identify the customer behind a message, look up its message ID in our own log of message IDs.